A fitness instructor wants a tally of completed sets that everyone in her Zoom class can bump up. Her nephew, who is learning JavaScript, looks for the smallest example of one number kept in sync.

The shared counter example in the Zoom plugin for Claude (Anthropic's knowledge-work-plugins repository) syncs a value across Zoom App instances with only four capabilities: `connect`, `postMessage`, `onConnect` and `onMessage`. After `zoomSdk.config()` and `zoomSdk.connect()`, the work is done by a listener and an increment function:

```javascript
zoomSdk.addEventListener('onMessage', (event) => {
  const msg = JSON.parse(event.payload);
  if (msg.type === 'count-update') {
    count = msg.count;
    render();
  }
});

async function increment() {
  count++;
  render();
  await zoomSdk.postMessage({
    payload: JSON.stringify({ type: 'count-update', count })
  });
}
```

Each increment updates the local `count`, re-renders, and posts a `count-update` message. Receivers overwrite their count with the value received, and `render()` writes it to the page.